**Q: Upgraded the Anthropic Java SDK and `external_id` is gone from beta user profiles. `trust_grants` too. Where did they go?**

Version 3.18.0 (2026-12-07) of the Anthropic Java SDK removed three fields from the beta user profiles resource: `trust_grants` together with its type, `external_id`, and `external_user_onboarded_at`. Update your code to use these replacements:

- `programs` in place of `trust_grants`
- `external_user_details.reference_id` in place of `external_id`
- `external_user_details.onboarded_at` in place of `external_user_onboarded_at`

The removal was part of a wider change in which the beta resource took on the same fields as the generally available resource, plus `policy_attestations`. Passing the older beta values `user-profiles-2026-08-18` or `user-profiles-2026-09-04` returns that older format, but the SDK's types do not describe it.